A machine may already have `AWS_REGION` set for other AWS work while a Claude Platform on AWS client has to use a different region. The environment can stay as it is, because a region given when the beta SDK client is created overrides that variable. In C# the setting is `AwsClientOptions.AwsRegion`. Java and Rust expose `.region()`, Go has `AWSRegion`, TypeScript and PHP accept `awsRegion`, and Python takes `aws_region`.